**Ignored settings `env` variables in Claude Code debug logs**

Claude Code's debug logs gained a useful detail in version 2.1.281, released September 23, 2026. Settings can define environment variables under `env`, but such a variable is ignored when the session's launch environment already sets it. From this version the debug logs named each settings `env` variable that was ignored for that reason, which showed where the launch environment had taken precedence over settings.